The head of planning at a regional bakery chain wants to try out changes on a working copy of his supply chain before he changes the real one. Some of his questions concern tomorrow's deliveries, and others concern where to produce in five years.

According to its Claude Marketplace listing, Optilogic lets users work with a live digital twin, meaning a software model, of their current supply chain. The listing says the twin is powered by agentic AI that combines three methods: mathematical optimization, simulation and demand modeling. Optilogic describes the decisions it supports as covering the full horizon, from day-to-day operational response to long-term network, transportation, inventory and production strategies. Both kinds of question the planner has fall inside that range. He reaches the platform from Claude by adding Optilogic and signing in with a free or paid Optilogic account.